Managed Agents: MCP Server (TypeScript) is a quickstart in Anthropic's claude-quickstarts repository. It is an MCP server that exposes the Claude Managed Agents Sessions API as nine tools, over stdio or Streamable HTTP. With it, Claude Desktop, Claude Code or claude.ai can drive the agents that are already in your workspace: list them, start a session, send a message and wait for the reply.